The highest listed overhead for the automatic tool use system prompt on the Claude API is 804 tokens, reached when `tool_choice` is `any` or `tool`. Under `auto` or `none`, the highest listed figure is 675 tokens. That prompt enables tool use and is counted this way when one or more tools are provided. Both maximums belong to a single model, Claude Opus 4.7.